Per-customer workspace isolation is an IAM pattern on Claude Platform on AWS that restricts a role to a single workspace. The first statement allows all actions on the workspace ARN, and the second enables API key authentication. Neither grants `AssumeConsole`, the Claude Console action, which does not bind to a workspace ARN and which a single-workspace role should not have.

```json
{
  "Version": "2012-10-17",
  "Statement": [
    {
      "Effect": "Allow",
      "Action": "aws-external-anthropic:*",
      "Resource": "arn:aws:aws-external-anthropic:us-west-2:123456789012:workspace/wrkspc_01AbCdEf23GhIj"
    },
    {
      "Effect": "Allow",
      "Action": "aws-external-anthropic:CallWithBearerToken",
      "Resource": "*"
    }
  ]
}
```